# How to connect Claude Code on WSL2 to a JetBrains IDE

When Claude Code runs inside WSL2 and the JetBrains IDE runs on the Windows host, you may see "No available IDEs detected". Usually WSL2's NAT networking or Windows Firewall is blocking the connection between the two. WSL1 shares the host's network directly, so it isn't affected.

The recommended repair is a Windows Firewall rule that admits WSL2 traffic, because it leaves your current WSL2 networking mode unchanged.

**Step 1: Work out your subnet.** In the WSL shell, print the address:

```bash
hostname -I
```

Keep the first two segments and append `.0.0/16`. An address of `172.21.123.45` gives the subnet `172.21.0.0/16`.

**Step 2: Add the rule.** Open PowerShell as Administrator. Replace both occurrences of `172.21.0.0/16` with your own subnet, then run:

```powershell
New-NetFirewallRule -DisplayName "Allow WSL2 Internal Traffic" -Direction Inbound -Protocol TCP -Action Allow -RemoteAddress 172.21.0.0/16 -LocalAddress 172.21.0.0/16
```

**Step 3: Restart.** Close and reopen both the JetBrains IDE and Claude Code so that the rule takes effect.

**The alternative.** On Windows 11 22H2 or later, you can switch WSL2 to mirrored networking instead. Put these lines in `.wslconfig` in your Windows user directory:

```ini
[wsl2]
networkingMode=mirrored
```

Then restart WSL by running `wsl --shutdown` from PowerShell. Windows 10 doesn't meet the version requirement for mirrored networking, so use the firewall rule there.